**Troubleshooting entry: "I can't find a prompting guide titled Claude Mythos"**

*Symptom.* An application calls Claude Mythos 5.2, Mythos 5.1 or Mythos 5. Anthropic's model-specific prompting guides carry the titles Claude Fable 5.2, Fable 5.1, Fable 5, Sonnet 5.6, Sonnet 5.5, Sonnet 5, Opus 5.6, Opus 5.5, Opus 5, Opus 4.8 and Haiku 5.5, and none is titled Mythos.

*Cause.* Each Claude Mythos model shares a guide with the Claude Fable model that has the same version number.

*Fix.* Match the number:

1. Claude Mythos 5.2 uses "Prompting Claude Fable 5.2".
2. Claude Mythos 5.1 uses "Prompting Claude Fable 5.1".
3. Claude Mythos 5 uses "Prompting Claude Fable 5".

Read that guide first, and move to the general prompting techniques afterward.

*Related mistake: opening a neighboring version.* The 5.2 and 5.1 guides both discuss effort, finishing long tasks, and user-facing progress updates, so they are easy to mix up. The 5.2 guide frames effort as effort calibration, and the 5.1 guide as effort levels. Their other topics tell them apart.

The guide for Claude Fable 5.2 and Mythos 5.2 lists differences from earlier models. Beyond the shared topics, it covers approvals, code ownership, subagent delegation, caution that builds up, prompts and harnesses designed for earlier models, final reports, and safeguard refusals.

The guide for Claude Fable 5.1 and Mythos 5.1 lists differences from Claude Fable 5. Its remaining topics are passing thinking blocks back unchanged, tool-call batching in agent loops, search triggering at low effort, formatting, and writing density.

A developer on Mythos 5.1 who has a question about thinking blocks belongs in the Fable 5.1 guide, while a developer on Mythos 5.2 who has a question about approvals belongs in the Fable 5.2 guide.